**My StockPilot eval run shows "infra" retries, a question mark under tokens and F3 as PASS-SLOW, and the deploy printed "preview unavailable." Did I break something?**

None of those four outputs points to a bug in your code. In the StockPilot workshop, `infra: ... (retried N×)` in eval output reflects transient API overload, and the remedy is to re-run that task. A `?` in the tokens column means usage capture raced, and the result is still valid. PASS-SLOW on task F3 means the agent got the answer right but went over the token budget, which is the baseline behavior. The `preview unavailable` note on deploy means a research-preview feature isn't enabled for your key; it is harmless, and the deploy still succeeded.